**`effort` inside `output_config`: the depth control for always-on thinking**

`effort`, nested under `output_config` in a Claude Messages API body, is how a request sets thinking depth on Claude Opus 5.6, Claude Sonnet 5.6 and Claude Opus 5.5. It takes over that job from thinking budgets and from `{"type": "disabled"}`, both of which return a 400 on these models. When no value is given, the three models run at `medium`. Claude Opus 5 has a different default, `high`.

```json
"output_config": {"effort": "high"}
```